Before merging a week of work on a photo-upload feature, Adaeze wants a security check of just what she changed. A few edits are still uncommitted, and some scratch files are lying around.

The Claude Security plugin in Claude Code offers a change scan, which examines only a diff. When her branch has commits that its base doesn't, the `/claude-security` menu offers to scan only that diff. Change scans require Git.

She prepares the branch first. Edits that she wants scanned get committed, and everything else gets stashed from her shell:

```bash
git stash -u
```

Then she runs `/claude-security` at the Claude Code prompt and picks the scan of her changes. If Adaeze would rather not commit or stash, the alternative is a full scan, which reads the working tree.